For a museum's audio-guide project, a developer keeps writing throwaway programs just to see what the Claude API returns for a given exhibit description. Each small experiment means opening an editor, setting up a client and printing the result, when she would rather type one line in the terminal window she already has open.

The `ant` CLI fits this habit. It is a command-line tool that gives access to the Claude API from a terminal, and every API resource appears in it as a subcommand. A Messages API call, for example, is `ant messages create`. The tool also handles the chores around a call: it formats output, filters responses, and accepts input from YAML or JSON files, so her exhibit requests can live in files. To get started on macOS, Linux or WSL, she installs it and signs in:

```bash
curl -fsSL https://platform.claude.com/install/ant.sh | sh
ant auth login
```